**Keeping a person's hooks modules from loading**

An administrator can block the hooks modules people bring to Claude Code, whether installed, passed with `--plugin-dir` or kept in the mods folder, through managed settings:

```json
{
  "pluginConfigs": {
    "cc-plugin-sec-default@builtin": {
      "options": { "allowManagedModsOnly": true }
    }
  }
}
```

Such a plugin goes on past the user tier with `provides.modules` emptied; one in a dev-mods folder is refused entirely. A second option, `forceHotReloadPrompt`, triggers a question about any plugin in a session's dev-mods folder, module or no module, unless a person has already approved that folder there. Both take effect at `plugin.register` in the sec-default mod.